**Two costs to weigh before editing tool results in the history**

The earlier the first edited message sits, the more of the prompt cache is lost, since invalidation starts there and extends onward. A second cost is conditional: where Claude's responses include thinking blocks, the altered history may not pass the prefix check. Both effects come from the message edits that some async tool error fixes require in the Claude Messages API, namely turning async calls into ordinary calls with one final result each.